Luis runs IT for a company on a Claude Enterprise plan. An engineer reports that she can't get Claude Code to start a mockup from the ready-made design format on her claude.ai account.

She's trying to use an artifact template, here Claude Design. Luis can check the requirements for using a template from Claude Code:

- Artifacts must be available in her session.
- On Team and Enterprise plans, the template must be turned on for the organization. If it's off, an Owner turns it on under **Organization settings > Artifacts** on claude.ai.
- On Enterprise plans with custom roles, her role must also include the template.

If Luis isn't an Owner, he asks one to make the change. Starting the Design template with `/design` additionally needs Claude Code v2.1.265 or later, and the Docs and Sheets templates need the Claude Docs connector.